**I've handled streamed text for years, and my handler reads content only from delta events. With Claude's code execution tool it never captures the command output. What am I missing?**

The output isn't in a delta at all. On a streaming Claude API request, each code execution result arrives whole in a single `content_block_start` event, so a handler that ignores the body of start events drops it.

```sse
event: content_block_start
data: {"type": "content_block_start", "index": 2, "content_block": {"type": "bash_code_execution_tool_result", "tool_use_id": "srvtoolu_xyz789", "content": {"type": "bash_code_execution_result", "stdout": "   A  B  C\n0  1  2  3\n1  4  5  6", "stderr": "", "return_code": 0, "content": []}}}
```

Read `stdout`, `stderr` and `return_code` directly from that event. To link the result with its call, match `tool_use_id` (here `srvtoolu_xyz789`) to the `id` of the earlier `server_tool_use` block.